Overturning a Maintainer's decision by majority vote, settling a dispute, and appointing or removing a Maintainer are powers of one group in the Model Context Protocol (MCP) project. This group also guides the MCP specification and the project's direction. Its members are admins on every MCP repository, yet they submit changes through pull requests just as outside contributors do. They are the Core Maintainers.